A signed token for a Zoom Video SDK session has to carry the app's key, the session topic and the participant's role. In the partner-built Zoom plugin for Claude, found in Anthropic's knowledge-work-plugins repository, the Next.js examples put these into the JWT payload under short claim names. If the request supplies no role, the value 1 is used.

```typescript
app_key: process.env.ZOOM_SDK_KEY,
tpc: topic,
role_type: role || 1,
```

Alongside those three, the object includes `version: 1` and two time values, so the complete set is `app_key`, `tpc`, `role_type`, `version`, `iat` and `exp`.